Once per hour is an example of how often a marketplace of Model Context Protocol (MCP) servers would refresh its listings with new metadata. The guiding expectation for such downstream aggregators is steady but infrequent syncing. The metadata is pulled through the API of the MCP Registry, the official centralized repository for publicly accessible MCP servers, which is currently in preview.